Two readers can look at the same summary written by Claude and disagree about its quality, since each may care about something different. A summary that suits one use case, audience or level of detail may be a poor fit for another, and objective metrics that would settle the question are often missing. For these reasons the Claude Cookbook guide "Summarization with Claude", published August 7, 2024, calls evaluating summarization quality notoriously hard compared with many other natural language processing tasks.